An observatory's scheduling assistant calls a weather tool, then a moon-phase tool, then books telescope time. Its developer wants Claude to weigh the results as it goes and has drafted a second "planner" request to run outside the loop.

Thinking, Claude's reasoning before it responds, can run inside a tool loop on the Claude API. A tool loop is the cycle in which Claude calls a tool and the application answers with another request. With thinking configured through the `thinking` field, the application has thinking blocks to send back to the API as the loop continues, so the code needs to hold on to them.

Two controls govern spend. `max_tokens` is a hard limit on thinking and text together, each request of the loop has its own, and too low a value cuts off the answer. A task budget paces the whole loop as a target, not a cap.